**Decision Guide: Setting the Party Role in `/matter-intake`**

Identification is the first intake step of the `/matter-intake` skill in the litigation-legal plugin of Anthropic's claude-for-legal repository. It records five items: the matter name, the counterparty, the matter type (`contract | employment | ip | regulatory | investigation | product | other`), our role (`plaintiff | defendant | claimant | respondent | investigated`) and the jurisdiction, meaning the court, arbitration forum or regulatory body.

How the role gets filled depends on the practice profile. This is the file `~/.claude/plugins/config/claude-for-legal/litigation-legal/CLAUDE.md`, which the skill loads before anything else for risk calibration, landscape and stakeholders. The relevant setting is `## Side`.

- **If `## Side` is `plaintiff` or `defense`:** the skill tells Claude to pre-fill the role from that default and confirm it with the user.
- **If `## Side` is a "both — default X" variant:** the same rule applies, so the role is pre-filled from the default and then confirmed.
- **If `## Side` is `varies by matter`:** Claude is told to ask cold, with nothing pre-filled.

One instruction covers every case: "Never silently assume a posture the practice profile hasn't set."

The role has consequences beyond the intake, because it drives downstream skills in the plugin. For a plaintiff-posture matter, risk triage is routed to case value and contingency economics. For a defense-posture matter, it is routed to exposure, reserves and insurance tender.